**How do I see which Managed Agents environments I have, from Java?**

Use the beta `environments()` service in the Anthropic Java SDK. An environment is the object a Claude Managed Agents session points to through `environmentId`, and its ID starts with `env_`. Calling `list()` returns your environments, while `retrieve(...)` takes one ID and fetches that single environment.

```java
import com.anthropic.client.okhttp.AnthropicOkHttpClient;

var client = AnthropicOkHttpClient.fromEnv();

// Every environment
var environments = client.beta().environments().list();

// One environment, by ID
var env = client.beta().environments().retrieve(environment.id());
```

Here `environment` is the object that an earlier `client.beta().environments().create(...)` call returned. Reach for `retrieve` when you already hold the ID, and for `list` when you don't know it or want to look over what exists.